**Claude Tag Bundle: type name, resource path, contents?**

The type is `beta_claude_tag_bundle`, and it lives on `beta/organization/claude_tag/bundles`. The object carries three pieces of the Bundle: its name, its description and its instructions.

What it leaves out matters as much. The access that the Bundle grants isn't part of the object, so reading a Bundle won't tell you which repositories it opens up. Repository access, for example, comes from a separate Get Bundle Repositories request.

As for availability, the Claude Tag API is a beta that only Claude Enterprise organizations can use, and its beta header is `experimental-claude-tag-2026-10-21`.